Because Claude Haiku 5.5 has no server-side fallback, responsibility for a declined request falls on the application's own code. Migration from Claude Haiku 4.5 thus involves two tasks here. First, strip from prompts any instruction telling the model to write its reasoning. Second, add a branch in the client for the case where safety classifiers decline the request, which the Claude API signals with `stop_reason: "refusal"`.

```json
"stop_reason": "refusal"
```